The `marketing-monday` skill in Anthropic's Small Business plugin tells Claude that nothing posts publicly in reply to a review until the owner has read it, one review at a time. The gate holds even though several skills are chained, because "a merged brief does not become blanket approval to reply on the owner's behalf." If the list of customers who have gone quiet is worth working, the skill points the owner to the `/reactivate` command instead of starting win-back drafts inside the brief.